**They're called "vault credentials", so the secrets already sit in HashiCorp Vault or similar, right?**

No. Out of the box, a self-hosted Claude Managed Agents server puts the secrets of vault credentials in its own database. An external secret manager is something you opt into by adding a `secret_store` section to the server's settings file. The choices are AWS Secrets Manager, Google Cloud Secret Manager, Azure Key Vault, and HashiCorp Vault.

Once the section is there, the server writes the secret of each new vault credential to your secret manager, under a name prefix that you reserve for the server. Only a reference stays in the database. If you later remove the section, the server can't find the secrets that it wrote there until you restore the old values.